Curious about what Claude Code had noted about her, Grace opened the folder where Claude saves its notes and found several markdown files. She wasn't sure which one mattered.

Auto memory in Claude Code uses an index plus one topic file per memory:

```text
~/.claude/projects/<project>/memory/
├── MEMORY.md           # Index, one line per memory, loaded at session start
├── user_role.md        # One memory
├── feedback_testing.md # One memory
└── ...                 # Any other topic files Claude creates
```

`MEMORY.md` holds a single line for each memory and loads when a session starts, up to its first 200 lines or 25KB. The details sit in files such as `user_role.md` and `feedback_testing.md`. Claude reads and writes in this directory during the whole session, relying on `MEMORY.md` to know what is stored where.